A freelance developer named Tomás has taken a contract to add video calls to a fitness coach's Flutter app. He understands that the video library reports things as they happen, but he is unsure when to start listening and how to organize his reactions.

The Zoom plugin in the anthropics/knowledge-work-plugins repository answers with a three-step pattern for the Zoom Video SDK in Flutter:

1. Register the listener before joining the session or immediately after joining.
2. Map `EventType` values to handlers, so each kind of event has a function that deals with it.
3. Keep handler side-effects minimal and predictable.

Step one follows the plugin's broader advice to bind the SDK event listener early. The plugin also recommends that events flow through one reducer or state manager. Tomás writes his `EventType` mapping in that one place and keeps each handler small.